An explicit need in the use case is the condition for bringing Zoom webhooks or RTMS into a meeting integration. Without that need, Claude adds neither. The decision comes last, after the meeting-or-custom-video question, the Meeting SDK routing, the platform references and the REST API step. That ordering is the workflow of the `/build-zoom-meeting-app` skill, which belongs to the partner-built Zoom plugin for Claude in the repository anthropics/knowledge-work-plugins.